**Can I tighten which sites an agent may browse without starting a new session?**

Yes. In Claude Managed Agents (beta), `sessions.update()` can change two parts of the agent configuration on a session that already exists: `agent.tools` and `agent.mcp_servers`. That covers permission policies as well as the per-tool web settings, such as `allowed_domains` and `blocked_domains` for web search and web fetch. Once the update succeeds, the new domain lists apply for the rest of the session.

Two conditions matter. The session has to be `idle`, so interrupt it first if it's running. The arrays that you send also replace the existing ones in full, which means the new `tools` array must include every tool and setting you want to keep alongside the changed domain list.